A sailing-passage planner on `claude-mythos-5-2` summarizes a chat up to the skipper's latest message. The first message it holds back is an inserted system note about a new tide-table tool. Claude's reasoning in the later replies stops being accepted.

The boundary is wrong. With compaction on the Claude API (beta, header `compact-2026-09-04`), the first kept message, the one right after the compaction block, must have a different role from the last summarized message, and it can't be a mid-conversation `role: "system"` message. Otherwise the API merges it into the last summarized message, and the conditions for keeping thinking valid on a preserved-thinking model no longer hold.

A dependable way to choose the boundary is to compact exactly the `messages` of a request the planner already sent. The kept turns then begin with Claude's reply to that request.